**Repeated text in a streamed reply after a fallback**

A chat interface may show the same passage twice when a fallback model takes over mid-reply. With auto-resume enabled through `BetaAutoResumeMiddleware` in the Anthropic Python SDK, the fallback model rewrites the text from its start instead of picking up mid-way.

The signal to watch for is the `fallback` block. It is absent from `text_stream`, which yields only text deltas, so the app has to read stream events. On seeing the block, erase what the reply has displayed since the most recent tool result. Only the display changes: the history returned to the API must stay unmodified.